**Q: User profile on a customer's EFS bucket: editable like the other metadata, right? I'd rather get the storage hooked up now and tidy up ownership next sprint.**

No, it can't wait. On Claude Platform, the customer's user profile has to be set at the moment you connect a customer-held Enterprise Frontier Safeguards (EFS) bucket, and there is no way to add it afterward. The risk is concrete: a bucket connected without the profile can end up receiving other customers' data. In the Claude Console, select **Use this storage destination exclusively for one of your customers** and pick their profile. With the Admin API, include `user_profile_id` in the `POST /v1/organizations/external_storage` request.